**PHP SDK: can't find `stop_details` on a refused compaction response. Wrong name?**

In PHP the field is `stopDetails`. The name follows each SDK's casing:

- API response field: `stop_details`
- Java and PHP: `stopDetails`
- C# and Go: `StopDetails`

It matters for threshold compaction in the Claude Messages API (beta, the `compact_20260112` edit) when `pause_after_compaction` is on and safeguards block the summary. The stop reason is then `refusal` instead of `compaction`, and this field gives the policy category. A category is reported only if there is one, so your code should handle a refusal that names none. The `compaction` block in such a response carries no summary, which means the original messages have to be kept for the next request.